**Asynchronous content removal for very large memory stores**

Deleting an agent memory store does not always remove its content in the same step. When the store is very large, the removal of its memory content may finish asynchronously. Anthropic's Compliance API activity feed, available at `GET /v1/compliance/activities`, logs the deletion of the store under the activity type `platform_memory_store_deleted`, which is distinct from the type for archiving, `platform_memory_store_archived`.